**Definition of done for long-running Claude Tag tasks**

A definition of done states what must happen before a task counts as finished. For long-running Claude Tag work in Slack, include "push the branch" or "post the file" in it. Also ask Claude to commit and push early, or to post drafts into the thread as it goes. These steps keep work from living only in the thread's isolated workspace, which is recycled after a period of inactivity.